# Code review: handlers for MCP, trigger and notification outputs

A pull request adds these handlers to an app built on the Claude Agent SDK for TypeScript. Each function receives one built-in tool's output.

```typescript
function onList(out: any) { return out.resources.map((r: any) => r.uri); }
function onRead(out: any) { return out.contents[0].text.trim(); }
function onTrigger(out: any) { return out.json.id; }
function onPush(out: any) { return "Notification sent"; }
```

**`onList`.** The tool that lists MCP (Model Context Protocol) resources is named `ListMcpResourcesTool`, and its output, `ListMcpResourcesOutput`, is the array itself. There is no `resources` wrapper, so call `out.map`. Every entry has `uri`, `name` and `server`, while `mimeType` and `description` may be missing.

**`onRead`.** `ReadMcpResourceTool` returns a `contents` array and an optional `error` string. Inspect `error` first. Within each item only `uri` is required, and `mimeType`, `text` and `blobSavedTo` are all optional, so `text.trim()` can throw.

**`onTrigger`.** In `RemoteTriggerOutput`, `json` is a string holding the API response body, so it has no properties such as `id` to read until it is parsed. The numeric `status` is the API response status, and `summary` is optional.

**`onPush`.** The `PushNotification` tool can skip delivery. Its output has a required `message` and the optional fields `pushSent`, `localSent`, `sentAt` and `disabledReason`. The last one gives the reason for a skip: `"config_off"`, `"user_present"` or `"no_transport"`.

Suggested replacement for the last handler:

```typescript
type PushNotificationOutput = {
  message: string;
  pushSent?: boolean;
  localSent?: boolean;
  disabledReason?: "config_off" | "user_present" | "no_transport";
  sentAt?: string;
};

function onPush(out: PushNotificationOutput): string {
  if (out.disabledReason) return `Skipped: ${out.disabledReason}`;
  return out.pushSent || out.localSent ? "Notification sent" : out.message;
}
```